**My GitLab repo uses an SSH remote, so Claude Code's `/ship` never touches my tokens, right?**

That's mistaken. `/ship` opens a pull request, reviews it, and starts a watch, in which Claude keeps working on checks, conflicts, and comments. `/steward` starts a watch on an open pull request without the review. On GitLab, Bitbucket, and Azure DevOps, Claude Code reads and writes for both commands through the host's web API, and it can send that API the token or password that git keeps for the repository's HTTPS address, or your `glab` token. Having an SSH remote doesn't prevent this. The one exception is a limited watch, where the SSH remote does keep that sign-in from being sent.